**I figured a negative integer in Voyage AI's `binary` output meant the underlying embedding value was negative. My first element is -51, so dimension one is negative?**

That integer describes eight dimensions, not one. In Voyage AI binary quantization (`output_dtype` of `binary` or `ubinary`, on supported models), values less than or equal to zero become 0 and positive values become 1. Each group of eight bits is packed into one integer, leftmost bit most significant.

The `binary` type uses the offset binary method, which subtracts 128 from the unsigned number. Your -51 is 77 - 128, and 77 is 01001101, the number `ubinary` (`uint8`) would return. Reading left to right, dimensions 2, 5, 6 and 8 were positive, while dimensions 1, 3, 4 and 7 were zero or negative.